**Q: I've just found the Windows video skill in the Zoom plugin for Claude. Which SDK version does it cover, and where should I begin?**

The `video-sdk/windows` skill, part of the partner-built Zoom plugin in Anthropic's knowledge-work-plugins GitHub repository, is based on Zoom Video SDK for Windows v2.x. Begin with its SDK Architecture Pattern document, `concepts/sdk-architecture-pattern.md`. The skill calls that document "your key to unlocking the entire SDK" and says to read it first. It describes a universal 3-step pattern for any feature: get a singleton (the SDK, helpers, session or users), implement a delegate that receives event callbacks, then subscribe and use.